Agent Battle, the workshop in the `agent-battle/` directory of Anthropic's `anthropics/cwc-workshops` GitHub repository, is licensed under Apache 2.0, and its README points to `LICENSE` for the terms. The materials are a workshop demo that is not maintained and not accepting contributions. Security issues can be reported to security@anthropic.com, though Anthropic does not commit to fixes or timelines.